An engineering manager tracks where his team's week goes and finds two large blocks: writing the code, then reading each other's changes before they ship. He wants reported numbers on whether an AI tool has shortened both.

Anthropic's customer story about Classmethod, a Japanese cloud integrator, gives a figure for each. Using Claude Code, a command-line AI coding tool, Classmethod reduced development time for specific coding tasks by up to 90% and cut the time spent reviewing code by up to 80%.

Both figures carry limits. Each is an "up to" number, and the 90% applies to specific coding tasks rather than to all development. On the review side, Classmethod used /explain-pr and /review-pr commands for instant context and feedback, and was gradually introducing mandatory AI-powered self-reviews before pull requests in several projects.